An aircraft leasing startup sends its lease contracts to Claude for summaries, and its backend developer has collected several hundred summaries that staff attorneys rewrote by hand. She wants the model itself to learn from those rewrites, and she has spent an afternoon hunting for the place to submit them as training material.

The technique she wants is fine-tuning, which means training Claude on a custom dataset so that it adapts to one use case. Where it can be done is limited: Amazon Bedrock is currently the only route for fine-tuning Claude. Her training plan therefore has to run through Bedrock.

For additional details, she can read the AWS launch blog post on fine-tuning Claude 3 Haiku in Amazon Bedrock, at https://aws.amazon.com/blogs/machine-learning/fine-tune-anthropics-claude-3-haiku-in-amazon-bedrock-to-boost-model-accuracy-and-quality/.